**Q: What counts as a "workflow" when building with the Claude API?**

A workflow is a series of calls to Claude that you define in advance to solve a known problem or a known set of problems. You, the developer, decide the steps and their order.

The test for using one is whether you can picture the flow of steps ahead of time. If you know the exact sequence needed to finish the task, such as extracting key points from an article, drafting a summary from them and then shortening it, a workflow fits. The alternative is an agent, where Claude receives basic tools and formulates its own plan because the tasks aren't known in advance.